Three levels of need map to three roles on Claude Models on Google Cloud (Anthropic managed). Reading workspace resources through `get` and `list` permissions calls for Claude Viewer, `roles/claude.viewer`. Using any other permission on workspace resources calls for Claude User, `roles/claude.user`. Permissions checked on the Anthropic organization call for Claude Admin, `roles/claude.admin`. Since each of these predefined Google Cloud IAM roles contains the one before it, moving up a level removes nothing. The grant itself is made on the Google Cloud project.